**Claude Fable and Claude Mythos: version order decides readability**

Claude Fable and Claude Mythos share thinking blocks, meaning reasoning from earlier turns, at matching versions: Fable 5.2 with Mythos 5.2, Fable 5.1 with Mythos 5.1, and Fable 5 with Mythos 5. Across versions, the 5.2 models read blocks from 5.1 and 5, and the 5.1 models read blocks from 5. Older versions can't read newer ones, so moving from 5.2 to 5.1, 5.2 to 5, or 5.1 to 5 leaves the newer version's reasoning unread.